Having shipped a web agent, a team now wants Claude to operate a desktop video editor. They copy their constructor call across, including the site allowlist and the upload path rules, and ask which options carry over.

Three do. `BetaAbstractComputerToolset20260801`, the beta class for the computer use tool in the Claude Python and TypeScript SDKs, accepts `configs`, `confirm`, and `tool_configs` (spelled `toolConfigs` in TypeScript). They are passed the same way as to the browser toolset class. With `configs` the team can turn tools off, and `confirm` is the approval callback.

Three other pieces belong to the browser class alone. The computer class has no URL policy, no file policy, and no state report. The allowlist and path rules must come out of the copied call, and the team can't count on the computer toolset to apply those checks to the desktop.